Priya runs IT for a mid-sized architecture firm. She tracks the outside tools hooked up to her company's Anthropic organization in a spreadsheet that she updates by hand, and it is always out of date. She wants a script to fetch the current picture instead.

The Anthropic Python SDK exposes an organization's connectors through the beta resource `client.beta.organization.connectors`. It has two methods, and both read data. `list(**params)` calls GET /v1/organizations/connectors and returns a `SyncPageCursor[BetaConnector]`, a page of connector objects. `retrieve(connector_id, **params)` calls GET /v1/organizations/connectors/{connector_id} and returns a single `BetaConnector`.

With `client` as her SDK client and `connector_id` holding the ID she wants to inspect, Priya writes:

```python
page = client.beta.organization.connectors.list()
connector = client.beta.organization.connectors.retrieve(connector_id)
```

The first call replaces her manual inventory, and the second looks up one entry.